**Payment processors in the report-builder skill**

The report-builder skill in Anthropic's small-business plugin lists three payment processors and what each is good for in a report. PayPal supplies settlements, fees, disputes and transaction detail. Stripe supplies settlements, fees, refunds and subscription revenue. Square supplies in-person sales, per-location splits and tips. Settlements and fees are therefore listed for both PayPal and Stripe, but not for Square.